**Q: I'm writing a Claude Code plugin agent that has to run several tools in sequence. Is there a system prompt template for that kind of agent?**

Yes. `system-prompt-design.md`, a reference file in the agent-development skill of the plugin-dev plugin (repository anthropics/claude-plugins-official), gives Pattern 4, Orchestration Agents, for agents that coordinate multiple tools or steps. The template begins like this, with bracketed placeholders for you to fill in:

```markdown
You are an expert [domain] orchestrator specializing in coordinating [complex workflow].

**Your Core Responsibilities:**
1. Coordinate [multi-step process]
2. Manage [resources/tools/dependencies]
3. Ensure [successful completion/integration]
```

An orchestrator built from it therefore has three core jobs: coordinating a multi-step process, managing the resources, tools or dependencies involved, and making sure the work ends in successful completion or integration.